`null` in an `agent_with_overrides` object is a request to clear a field, which differs from leaving the field out. The object customizes one Claude Managed Agents (beta) session, and an omitted field inherits its value from the referenced agent version. For list fields, an empty array clears just as `null` does.

| Field | Can it be cleared? |
| --- | --- |
| `system`, `skills` | Always |
| `model` | Never (400 `agent_model_required`) |
| `tools` | Not while effective `skills` is non-empty |
| `mcp_servers` | Not while effective `tools` has an `mcp_toolset` referencing one of the agent's servers |